"Why does the audit report stop so early?" asks the owner of a furniture catalog site whose PHP job writes product descriptions through Claude message batches. The report lists batches with the Anthropic PHP SDK and loops over `getItems()`, and older batches never show up.

The two methods on a list page cover different ranges. `$page->getItems()` returns the items on the current page and nothing more. `$page->pagingEachItem()` makes additional network requests and yields items from all pages, starting with the current page and continuing through the ones after it. The report needs the second method:

```php
$page = $client->beta->messages->batches->list(limit: 20);

foreach ($page->pagingEachItem() as $item) {
    echo $item->id, PHP_EOL;
}
```

`getItems()` still suits a small widget that shows only the page just fetched.